**Customizing an auto-configured Spring AI MCP client**

When a Java application needs to adjust the Model Context Protocol (MCP) clients that the Spring AI starter creates, it can declare a customizer bean. The generic parameter of the bean reflects the kind of client involved, either sync or async. For the sync kind the declaration is `McpClientCustomizer<McpClient.SyncSpec>`, and for the async kind it is `McpClientCustomizer<McpClient.AsyncSpec>`.